Part 4 of the `/ramp` walkthrough, titled "Verification habits", is a segment allotted 2 minutes. `/ramp` is the student onboarding skill in the legal-clinic plugin of Anthropic's claude-for-legal GitHub repository, which serves law school clinics. Part 4 covers five items: treating every output as a starting point, verifying every citation, checking jurisdiction-specific details, handling `[UNCERTAIN: ...]` flags, and a reminder of how supervision works in the clinic. It comes after the practice exercises in Part 3 and before the closing recap.

```
/legal-clinic:ramp
```